Users of a music-production assistant load new effect plug-ins in the middle of a chat, and the app responds by adding a definition to the request's `tools` list. From then on the earlier reasoning no longer checks out, because preserved thinking on Claude Platform tests each replayed `thinking` block against an unchanged conversation, and a changed tool set (`tool_set_changed`) is a break.

Beta `inline-tools-2026-09-15` fits this case. It lets a request define a tool inside a message, so the new plug-in's tool is appended to the conversation and what was already sent stays as it was. That makes it an append-only form under preserved thinking.

The beta is documented for four platforms: the Claude API, Claude Platform on AWS, Claude Models on Google Cloud (Anthropic managed) and Microsoft Foundry. Where it is not available, measure and decide, and freeze and replay.